`domain_claim_initiated`, in the Compliance API, means a domain capture claim was initiated over personal accounts on verified domains. `domain_claim_deadline_updated` means the migration deadline of a pending claim was moved to a later or an earlier date by Anthropic staff or an automated process. `domain_claim_cancelled` means a pending claim was cancelled before it took effect, so the personal accounts on the claimed domains will no longer be migrated or deactivated at its deadline. `GET /v1/compliance/activities` can be filtered on any of these.